The `onboarding` skill in Claude for Manufacturing sets two guardrails on how far a plant's documents are trusted. Under the first, Claude is not to take vocabulary or a capability from a single document: one quote that says "tolerance ±0.0005" is not a demonstrated capability, so it needs two consistent sources or must ask. Under the second, a file that contradicts the user loses and is named. The user's answer is recorded, and the contradiction is stated once with the file so that a stale document gets found.